**Where can a Claude tool be redefined mid-conversation?**

A developer who calls Claude through Microsoft Foundry, Claude Models on Google Cloud (Anthropic managed), Claude Platform on AWS or the Claude API itself can swap in a new definition for a tool between turns. On those four platforms, a `tool_addition` block in a system-role message may hold the complete definition, shaped as `{"type": "tool_definition", "definition": {...}}`. On Vertex and Bedrock Mantle, tools can be added and removed only by reference to a name. The by-value capability is in beta, and its header is `inline-tools-2026-09-15`.